**Is merely reading the comments on a Claude artifact recorded, or only writing them?**

Viewing has its own record. The Compliance API endpoint `GET /v1/compliance/activities` returns a `claude_artifact_comments_viewed` activity (`ClaudeArtifactCommentsViewed` object) when an artifact's comments were viewed. This is a different type from `claude_artifact_commented`, which covers actions such as adding a comment or resolving a thread. The view record carries `claude_artifact_id` for the artifact, and an optional `claude_artifact_version_id` naming the version whose comments were served, when that version is known.

```
GET /v1/compliance/activities?activity_types[]=claude_artifact_comments_viewed
```